For weeks, a product manager used her team's wiki from Claude without signing in by hand. This morning the access is gone, and the helpdesk lead needs to know why.

He checks the Compliance API (`GET /v1/compliance/activities`) for `mcp_server_managed_auth_token_exchanged` activities. Under enterprise managed authorization (auto-connect), members are authorized to an MCP server with an identity assertion issued on their behalf. Her entry shows `error_type` "identity_assertion_refused": no assertion could be issued for this user and server, so the request was refused before a token exchange was attempted. Possible causes include organization membership that could not be confirmed, or an authorization server that is not the one an administrator confirmed.

This value is reported when access the user already had could not be renewed and, depending on the reason, when first connecting. The helpdesk lead reads `error_subtype` next, which names the reason.